**Token and namespace when installing the MCP Tunnels chart**

*Ready to install the MCP Tunnels Helm chart. Should I paste the token into values.yaml and use an existing namespace?*

For MCP Tunnels (private beta), store the Tunnels API token in an environment variable first, then install. A dedicated namespace is recommended for isolation.

```shell
# Paste your API token (input is hidden)
read -rs API_TOKEN && export API_TOKEN

helm install mcp-tunnel \
oci://us-docker.pkg.dev/anthropic-public-registry/charts/mcp-tunnel \
--version 0.1.0 \
--namespace mcp-tunnel --create-namespace \
-f values.yaml \
--set api.token="$API_TOKEN"
```

Revoke the token once the install completes. Using `--set` keeps it out of your values file, but Helm still records it in release history Secrets. Kubernetes Secrets aren't encrypted at rest by default, so the token stays recoverable from the cluster until revoked.